Noor, a financial analyst, had removed a plugin that her company installs for everyone, because she never used it. After the fleet moved to the Enterprise Admin Console, the plugin was back in Claude Desktop and switched on.

The Claude Desktop version decides this. Automatic import, which copies users' earlier work on the device into the organization, carries over a user's choice to turn off or remove plugins that the organization installs automatically only with Claude Desktop 20.10192.0 or later. On earlier versions, those plugins get installed and turned on again after the move. An admin who wants these choices preserved should update devices to 20.10192.0 or later and turn on **Automatically import earlier third-party sessions** before users sign in.